**respectGitIgnore in the Claude Code VS Code extension**

respectGitIgnore is a configuration of the Claude Code VS Code extension that controls including .gitignored files in file searches. Its default is true. The addition was listed in versions 2.0.30 and 2.0.31, dated October 30 and October 31, 2025. Version 2.0.34, released on November 5, 2025, gave the extension another setting, which configures the initial permission mode for new conversations.